"Commit the eval and transcripts" and "Don't commit" are the two alternatives to the recommended commit at the end of `/claude-api build-eval`, the workflow that builds evals for Claude apps. The first adds the `traces/` run transcripts to the committed eval, which pays off only if those transcripts are evidence the user wants in the repository. The second fits just one situation, a one-off eval that the user doesn't plan to rerun.